Podcast producers use a show-notes helper through whole seasons, and its developer treats "Bedrock" as one destination. The plan is to summarize past episodes' discussion, keep the current edit thread intact, and run it on Claude Sonnet 5.6.

Keep-tail compaction (beta, `compact-2026-09-04`) does that, but there are two Bedrock listings with different models. Amazon Bedrock (bedrock-runtime) includes six that plain Amazon Bedrock lacks: Claude Fable 5.2, Claude Mythos 5.2, Claude Opus 5.6, Claude Opus 4.6, Claude Sonnet 5.6 and Claude Sonnet 4.6. The reverse gap is a single model, Claude Mythos 5, found only in the plain listing. For Claude Sonnet 5.6 the helper therefore needs bedrock-runtime, where the feature is reached through the InvokeModel API with the beta in the request body. Claude Sonnet 5.5 appears in both listings.